**Worked Example: Supplier Profiles in One Repeatable Shape**

A purchasing team wants Claude to profile three packaging suppliers so that the profiles can be read side by side. The first draft of the prompt asked for "a brief, structured profile of each supplier." That wording is an abstract instruction. Anthropic recommends a technique called constraining with examples, in which the prompt contains a sample of the output you want, and describes it as more effective than abstract instructions.

The rewritten prompt has four parts in order: the role and task, the input data inside XML tags, a sample structure introduced by "Output following this example format:", and a request to apply that format to the real items.

```text
As a Procurement Analyst AI, your task is to profile our suppliers. Here is our supplier data:
<data>
{{DATA}}
</data>

Output following this example format:

<supplier>
  <name>Example Co</name>
  <overview>A 50-word summary.</overview>
  <strengths>- Bullet points</strengths>
  <weaknesses>- Bullet points</weaknesses>
  <strategy>A 30-word strategic response.</strategy>
</supplier>

Now, analyze BoxWorks, CartonLine and PalletPro using this format.
```

`{{DATA}}` stands for the supplier information that is filled in before the prompt is sent. The placeholder text inside each template tag describes what belongs there. "A 50-word summary." sets a length, and "- Bullet points" sets a style.

The template appears once even though three suppliers are named. Anthropic's market-intelligence example is built the same way. It gives one `<competitor>` template holding `<name>`, `<overview>`, a nested `<swot>` (strengths, weaknesses, opportunities and threats) and `<strategy>`, and it asks about two companies, AcmeGiant and AcmeDataCo. The sample reply contains two `<competitor>` blocks with identical structure, one for each company.